**Test size and rep count as precision knobs**

Test size (`n`, the number of held-out cases) and rep count (`reps`, how many times each prompt is run) together set the precision of a binary pass-rate score in an eval of a Claude-powered app. They combine in one rough formula for the half-width of the 95% confidence interval:

```
half-width ≈ 1/sqrt(n·reps)
```

Since only the product appears under the root, increasing either value shrinks the interval. The formula applies to pass/fail scoring, and extra reps help only with noise that each repeat actually re-samples.